**Q: I only got 20 plugin marketplaces back, and we have far more than that. How do I get the rest?**

Twenty is the default page size for List Plugin Marketplaces, the Claude API's beta Plugins API endpoint for Claude Enterprise organizations. Raise it with the `limit` query parameter, which takes any number from 1 to 1000. For anything beyond one page, read `next_page` in the response, which is either a token string or null, and send the token as the `page` query parameter on the following request. The `page` value can be at most 2048 characters long.

```bash
curl "https://api.anthropic.com/v1/organizations/plugin_marketplaces?limit=1000&page=page_MjAyNi0wOS0xNlQxNDowNTowOVo" \
    -H 'anthropic-version: 2026-10-21' \
    -H "Authorization: Bearer $ANTHROPIC_API_KEY"
```

Replace the token shown with the one from your previous response.